**A colleague claims Anthropic swapped in a completely different HTTP library for the Python SDK's 1.x release. True?**

Half true. The dependency did change, but to a relative of the old one. The `anthropic` Python SDK 0.x made its HTTP calls with `httpx`; 1.x uses `httpx2`, which is a maintained fork of `httpx`.

The change still deserves a search of your code. Modules containing `import httpx` or `from httpx` may be handing `httpx` objects to the SDK. Mocking and tracing tools that patch `httpx`, such as `respx`, `pytest_httpx`, `vcr`, OpenTelemetry's `HTTPXClientInstrumentor` and Sentry's `HttpxIntegration`, silently stop seeing the SDK's traffic after the move to 1.x.